**Pyright LSP: activation and use of diagnostics**

Pyright LSP is a Claude Code plugin that supplies a Python language server based on Microsoft's Pyright type checker. Once the plugin is installed, the language server activates automatically when the user opens Python files. According to the Claude marketplace listing, Claude then uses Pyright diagnostics, the checker's reports on the code, for two purposes: identifying type errors and providing more accurate code suggestions. The listing ties this to no particular Claude model version.